storefront-mcp-server in the `anthropics/commerce-agents` repository leaves two things out of its tool list. It serves no presentation tools, since those are declared as custom tools in the agent's manifest (`shopping-agent/agent.yaml`, which has 7 of them) and are executed by the host application. It also has no `load_skill` tool, because the Managed Agents platform loads skills itself. What the server does serve is the set of storefront tools.